**Glossary for calling the Claude API from GitHub Actions with federated identity**

*Workload Identity Federation (WIF).* A way for CI jobs to reach the Claude API with short-lived credentials. The workflow presents an identity token signed by GitHub, receives a short-lived Anthropic access token in exchange, and uses that access token for its API calls.

*Identity token.* A signed JSON Web Token (JWT) that describes one workflow run. Any GitHub Actions run can request one.

*Issuer.* The service that signs identity tokens. For GitHub Actions it is GitHub's hosted OpenID Connect (OIDC) issuer, `https://token.actions.githubusercontent.com`. That address shows up in the token as `iss`.

*Federation issuer.* Anthropic's registration of that issuer. Its `issuer_url` holds the same address as the `iss` claim:

```json
{
  "name": "github-actions",
  "issuer_url": "https://token.actions.githubusercontent.com",
  "jwks": { "type": "discovery" }
}
```

*JWKS and discovery mode.* The JWKS (JSON Web Key Set) holds the issuer's keys. GitHub makes its JWKS and its OIDC discovery document public, which is the reason to pick `"type": "discovery"`. When GitHub rotates the keys, Anthropic refreshes them automatically.

*Subject (`sub`).* The claim that encodes the repository and the trigger context. It opens with `repo:<owner>/<repo>:`, and the remainder depends on the run. A branch push ends in `ref:refs/heads/<branch>`, a pull-request run ends in `pull_request`, and an environment-gated deployment ends in `environment:<name>`. Pushing to main in `your-org/your-repo` yields `repo:your-org/your-repo:ref:refs/heads/main`.

*Federation rule.* The Anthropic resource that is matched against `sub` and other claims to determine which workflow runs can authenticate.